More than 6,000 conversations resolved, more than 1,300 hours saved and self-serve support rates as high as 87% were all recorded within six months of one company implementing Fin, the AI agent that Intercom runs on Claude. Anthropic's case study on Intercom reports these numbers as its startup example, and the company that saw them is the software business Synthesia.